**Q: With the handshake gone in the 2026-07-28 MCP spec, how does a server know which client is talking to it, and how does my client know which server answered?**

Each side states its identity as it goes. Under Model Context Protocol (MCP) specification revision 2026-07-28 (SEP-2575), clients SHOULD identify themselves on each request with `io.modelcontextprotocol/clientInfo`. Servers SHOULD do the same in the other direction by placing `io.modelcontextprotocol/serverInfo` in the `_meta` field of each result. Identification therefore happens per request and per result, since the `initialize`/`notifications/initialized` handshake no longer exists. Note the strength of the wording: both rules are SHOULD, not MUST, so they are recommendations rather than hard requirements.